Ten per month, free of charge, is the number of smart reports that each Claude Enterprise organization can run to analyze how its teams use Claude. Suppose that in one month an organization has six finished reports, one in progress, one queued and two that failed. Eight count toward the smart reports limit, because queued and in-progress reports are included and failed ones are left out.